The Claude Academy lesson "AI roles as Delegation outcomes", part of the course "AI Fluency for Creative Work", takes 30 minutes. It includes a video that runs 7 minutes. The video names the five shapes a Delegation decision tends to take, which are No AI, Consultant, Tool Builder, Co-Creator and Medium, and it describes the line along which those five split.